**Q: Which credentials does a Python `EnvironmentWorker` need, and does the key go to the client or to the worker?**

It goes to both. For a Claude Managed Agents (beta) self-hosted sandbox, this Python setup reads the environment key from `ANTHROPIC_ENVIRONMENT_KEY` and the environment ID from `ANTHROPIC_ENVIRONMENT_ID`. Here `get_order_status` stands for your own `@beta_async_tool` function:

```python
environment_key = os.environ["ANTHROPIC_ENVIRONMENT_KEY"]
environment_id = os.environ["ANTHROPIC_ENVIRONMENT_ID"]
async with AsyncAnthropic(auth_token=environment_key) as client:
    await EnvironmentWorker(
        client,
        environment_id=environment_id,
        environment_key=environment_key,
        workdir="/workspace",
        tools=lambda env: [*beta_agent_toolset_20260401(env), get_order_status],
    ).run()
```

The same key serves as `auth_token` on `AsyncAnthropic` and as `environment_key` on the worker. It authorizes posting results of custom tools, the tools your own code runs, so no Claude API key is needed on this host.